# The `/write-query` Skill: An Overview

Anthropic's GitHub repository anthropics/knowledge-work-plugins contains the Data Analyst plugin, which is designed primarily for Cowork, Anthropic's agentic desktop application, and also works in Claude Code. One of its skills, named `write-query`, takes a natural-language description and produces a SQL query that is optimized for the user's SQL dialect and follows best practices. A dialect is the variant of SQL that a particular database system speaks. The command takes a single argument:

```
/write-query <description of what data you need>
```

The skill's description names four situations that call for it. The first is translating a natural-language data need into SQL. The second is building a multi-CTE query with joins and aggregations, where a CTE (common table expression) is a named step written in a WITH clause. The third is optimizing a query against a large partitioned table. The fourth is getting dialect-specific syntax for Snowflake, BigQuery, Postgres and other systems.

Whatever the situation, the workflow has six steps in a fixed order:

1. Understand the request.
2. Determine the SQL dialect.
3. Discover the schema, if a warehouse is connected.
4. Write the query.
5. Present the query.
6. Offer to execute it.

Steps 3 and 6 depend on a connection. At the final step, Claude is told to offer to run the query and analyze the results when a data warehouse is connected. A user who prefers to run the SQL personally receives a query that is ready to copy-paste.